**Q: How can a tool call block show whether Claude made the call itself or whether it came from code execution? This is on the beta Messages endpoint of the Claude API.**

That is what the optional `caller` field is for. Both `tool_use` and `server_tool_use` blocks accept it, and it takes one of three forms. `{"type": "direct"}` means the model invoked the tool directly. The type `code_execution_20250825` marks an invocation generated by a server-side tool, and it carries a `tool_id` that must match `^srvtoolu_[a-zA-Z0-9_]+$`. The third type, `code_execution_20260120`, also carries a `tool_id` string.

```json
{
  "type": "tool_use",
  "id": "call_002",
  "name": "lookup_order",
  "input": {"order": "A17"},
  "caller": {"type": "code_execution_20250825", "tool_id": "srvtoolu_abc123"}
}
```

The direct form has no `tool_id`; it consists of the `type` alone.